**If I let a project thread loose on my laptop, will it ask before every command and file edit?**

Normally it won't. A Claude Code project thread (Projects is in public beta) that runs on your computer through Remote Control uses auto mode, in which Claude runs commands and edits files in the thread's folder without asking you each time.

The exception depends on that computer's Claude Code. If auto mode is unavailable there, or has been turned off, the thread runs without it. Any permission prompt it raises then appears inside the thread and waits for your answer. Open the thread to respond, because telling Claude to proceed in the project conversation leaves the thread waiting.